**Do I have to download the whole Claude Desktop offline installer every night just to see whether there's a new version?**

No. Each offline installer download URL for Claude Desktop on third-party (3P) redirects to the installer for the newest version whose rollout has completed, and the redirect's `Location` header contains the version number. Send a `GET` request without following the redirect, read `Location`, and compare the version with the one you last downloaded.

From a script, use `api.anthropic.com` in place of `claude.ai`, which can return HTTP 403 to scripts. For Windows x64:

```
GET https://api.anthropic.com/api/desktop/win32/x64/offline/latest/redirect
```

Just after a new version appears in `Location`, the download itself can fail with HTTP 404, so keep your last installer and retry later.